**Q: Our people reach AWS through single sign-on. Does Claude Desktop on 3P have settings for that with Bedrock, and can I just reuse the AWS region key?**

AWS SSO (single sign-on) for Bedrock has four keys of its own in Claude Desktop on 3P (third-party), including a dedicated region key:

- `inferenceBedrockSsoStartUrl` is the AWS SSO start URL.
- `inferenceBedrockSsoRegion` is the AWS SSO region.
- `inferenceBedrockSsoAccountId` is the AWS SSO account ID.
- `inferenceBedrockSsoRoleName` is the AWS SSO role name.

The SSO region therefore goes in `inferenceBedrockSsoRegion`, which is a different key from `inferenceBedrockRegion` (AWS region). The four SSO keys belong to the Connection category, and each also works with an Admin Console deployment.